A Claude API request to `claude-opus-5-6` that sets no effort value still involves adaptive thinking, and it runs at `medium`. Two properties of Claude Opus 5.6 explain this. Adaptive thinking, where the model itself judges how much thought a request needs, is always on for this model, and `medium` is its default effort on the Claude API. Changing the depth of that thinking is the job of the effort parameter.